**Full list of client-sent event types in Claude Managed Agents?**

*Writing a wrapper around Managed Agents sessions and want an enum of everything my client can send. What goes in it?*

Six event types belong in it, all sent with `POST /v1/sessions/{id}/events`:

- `user.message` delivers a user message.
- `user.interrupt` interrupts the agent while it is running.
- `user.tool_confirmation` approves or denies a tool call that paused for approval.
- `user.custom_tool_result` supplies the result of a custom tool call.
- `user.define_outcome` starts a rubric-graded iterate loop.
- `system.message` appends privileged system-level context for the current turn and every later one.

Note the prefixes when you write the enum. Five types begin with `user.`, while `system.message` has the `system.` prefix and works only when the agent's primary model supports it.